After reading his growth report, a gym owner thinks his two managers might want to see it in their team chat, but he does not want anything posted before he has decided.

Anthropic's Small Business plugin covers this in its growth-pulse skill, whose report is called a pulse. Once the pulse has been presented, Claude is told to offer a single time to save it as a file or post it to Slack. Posting to Slack is an outward write, so it happens only on an explicit yes, and the offer itself serves as the approval gate. If the gym owner says yes, Claude posts or saves. If he says no, or simply doesn't answer, Claude moves on and does not ask a second time.